**`/demand-draft`: handoff to `matter-intake`**

After drafting a demand letter, the `/demand-draft` skill in the litigation-legal plugin of Anthropic's claude-for-legal repository offers to create a tracked matter. If the user accepts, the skill tells Claude to trigger `matter-intake` with fields pre-populated from the demand intake:

- counterparty
- type
- jurisdiction
- `source: demand-letter`
- initial theory
- internal stakeholders

The user then reviews the pre-filled fields and confirms them.